**Wire-level assertions in anthropic-sdk-ruby tests**

The anthropic-sdk-ruby CLAUDE.md says a test of request-shaping code is meaningful when it asserts on the exact wire request. It offers two ways to do that:

```ruby
assert_requested(…) { |req| … }
request_options: {middleware: ->(req, nxt) { … }}
```

The first is WebMock's and must be paired with a real `assert_*`. Plain `webmock` is loaded, so `assert_requested` alone doesn't count towards `prove_it!`, the setting that requires every test to assert something. The second is a capturing middleware. Streaming tests serve literal SSE bytes and check `accumulated_message`.